The PDF skill's advanced reference, `research-agent/.claude/skills/pdf/REFERENCE.md` in the anthropics/claude-agent-sdk-demos repository, handles password-protected PDFs with the Python library pypdf. Its example opens the file with `PdfReader`, checks the `is_encrypted` attribute, and calls `decrypt` with a password only when that check is true. A `try` block wraps all three steps, so any exception ends in a printed message that begins "Failed to decrypt:".

```python
# Handle password-protected PDFs
from pypdf import PdfReader

try:
    reader = PdfReader("encrypted.pdf")
    if reader.is_encrypted:
        reader.decrypt("password")
except Exception as e:
    print(f"Failed to decrypt: {e}")
```